A total of 119 languages is the coverage claimed for one transcription plugin in the Claude marketplace. Its listing says recorded audio and video come out as accurate text, with labels for speakers and timestamps attached. That figure and that description of accuracy both come from the marketplace page for Scriptivox.